Named sessions were added in Claude Code 2.0.64 on December 10, 2025. The `/rename` command gave a session a name, and that name could then be used to resume it, either inside the REPL (the interactive prompt) or from the terminal:

```
/resume <name>
claude --resume <name>
```

Version 2.0.64 also improved the `/resume` screen: forked sessions were grouped, and two keyboard shortcuts were added, P for preview and R for rename.